The Starting Position Snapshot, which holds a learner's starting stance on AI and a named concern, is the reference point for a reflection in the "Putting It All Together" lesson of Claude Academy's AI Fluency for Creative Work course. Learners consider what has changed in their stance and what stayed the same. They also judge whether their personal AI use policy answered the named concern, managed it, or drew a line for it.